What a differentiated lesson package says and how it looks are governed by separate files in Anthropic's `k12-lesson-differentiation` skill, part of the k12-teacher-skills repository. The look depends on the path taken and is set by either `rendering/docx.md` or `rendering/claude-artifact.md`. Content rules are mandatory for all four documents and apply whichever path is used. They are read in at Step 5, ahead of any document creation, from the file called the output contract, `references/output.md`.